**Q: Moving from Claude Fable 5.1 to 5.2. What stays the same in my requests?**

The basic Claude API surface carries over to Claude Fable 5.2 (`claude-fable-5-2`). Thinking is always on, and effort defaults to `high`. Prefill (writing the start of the model's reply yourself) isn't supported, and neither are sampling parameters. A forced `tool_choice`, which requires the model to call a tool, returns a 400. Responses can still end with the `refusal` stop reason, so keep that handler.

Sizes match as well: the same tokenizer, a 512-token minimum for caching, a 1M-token context window and 128K max output. Separately, Claude Fable 5.2 has four breaking changes to review, covering history editing, thinking-block compatibility, the computer use tool and advisor models.